A Zoom meeting join that times out in the browser, or is refused with a browser restriction error, commonly traces to one of three things. In a development environment, mixed content or non-HTTPS can be responsible. SDK resources can also be broken by Content Security Policy (CSP) or proxy rewriting. An organization's policy may instead block WebSocket, media or Zoom domains at the network level. The partner-built Zoom plugin for Claude lists these under "Common Root Causes" in its Meeting SDK web reference on timeouts and browser restrictions.